"Can we A/B test the pricing page?" is the kind of quick question that a product manager can put to Anthropic's claude-for-legal Product Counsel Plugin on a self-serve basis. The reply arrives within the same minute and draws on the company's risk calibration table, and the question is passed on to a real review when one is warranted. The command that handles such questions is `/product-legal:is-this-a-problem [question]`:

```
/product-legal:is-this-a-problem "Can we A/B test the pricing page?"
```